The owner of a bike shop wants the merchant assistant never to change prices beyond a set limit. Her contractor added a sentence to the prompt stating the limit and called the job finished. She asks whether that is enough.

According to the commerce-architecture skill of the commerce-builder plugin, in Anthropic's anthropics/commerce-agents repository, it is not. A cap or a permission must not be enforced in prompt text alone; it belongs in the executor or the backend.

The executor is the code every tool call runs through, here `MerchantToolExecutor` in `merchant_agent/executor.py`, on the Messages API runtime, the Agent SDK toolset, and the MCP server alike. The backend is the class a deployment implements, here `MerchantBackend`, where eligibility, pricing, inventory, and quantity rules are enforced. The contractor needs to put the limit in one of those two places.